**Do I need a second lookup to judge a request for more Claude usage?**

*Building an approvals page for Claude Enterprise. I planned to fetch each requester's limit separately.*

Usually you don't. A spend limit increase request with status `pending` in the Spend Limits API normally carries a live `spend_summary`. It shows the member's current effective spend limit (the limit that applies to them after overrides and inheritance) and their period-to-date spend, so the reviewer can decide from the request itself.

Handle the gap, though: `spend_summary` might be `null` on a pending request if it could not be computed. The same two figures are also available per member from `GET /v1/organizations/spend_limits/effective`. On `approved` and `denied` requests the field is always `null`.